**Q: Which systems feed the portfolio-rebalance-review skill in Claude for Financial Advisors, and what comes out?**

Performance comes from the firm's connected portfolio platform, which can be Orion Connect, Addepar or Envestnet/Tamarac. Holdings and tax lots come from the custodian, Schwab. With that data, the skill in Anthropic's plugin analyzes allocation drift, meaning how far the portfolio has moved from its targets, against the IPS (investment policy statement) or the model portfolio. It maps the client to a model portfolio and prepares a rebalance that includes tax-aware rebalance opportunities to consider. It also writes a rebalance rationale memo for the compliance file. Under the plugin's design, Claude gathers and presents the information, while the advisor makes the recommendation and gives the advice.